**Q: Our router sends some turns of a chat to Claude Fable 5.2 and others to Claude Fable 5.1. No errors so far, so the thinking history must be intact, right?**

A clean response doesn't prove that. Some model switches drop the conversation's reasoning without returning any error, and going from Claude Fable 5.2 back to Claude Fable 5.1 is one of them. Claude Fable 5.1 can't read the thinking blocks that Claude Fable 5.2 produces, so those turns run without the earlier reasoning and your error logs show nothing.

Claude Mythos 5.2 handles thinking blocks the same way. Before your router moves a conversation to or from either model, check whether that particular switch is one that keeps the reasoning.